The "Claude Code for Financial Services" webinar, offered on demand on claude.com, lists among its learning topics how to build agents for financial services (FSI) workflows using Claude Code and the Agent SDK. It also teaches best practices for deploying three kinds of agents in production: SWE (software engineering) agents, compliance agents and claims agents.